# Worked Example: From a Python Signature to a Claude API Tool Specification

**Task.** Describe the following Python function so that Claude can call it as a tool through the Claude API.

```python
from datetime import datetime

def get_current_datetime(date_format="%Y-%m-%d %H:%M:%S"):
    if not date_format:
        raise ValueError("date_format cannot be empty")
    return datetime.now().strftime(date_format)
```

A tool specification consists of three main parts, `name`, `description` and `input_schema`, and the function supplies material for each.

**Name.** The name should be clear and descriptive. The function's own name, `get_current_datetime`, meets that standard.

**Description.** This text covers what the tool does, when to use it and what it returns. The function returns the present date and time in whatever format was requested.

**Input schema.** This is the JSON schema for the arguments. There is one, `date_format`, and it is a string. It gets a detailed description of its own, separate from the tool's description, which tells Claude that the value uses strftime format codes.

**Default value.** The signature gives `date_format` the default `"%Y-%m-%d %H:%M:%S"`. That value goes into a `"default"` key on the property, and the argument stays out of `required`. With no other arguments to list, `required` is `[]`.

**Result.**

```python
get_current_datetime_schema = {
    "name": "get_current_datetime",
    "description": "Returns the current date and time formatted according to the specified format",
    "input_schema": {
        "type": "object",
        "properties": {
            "date_format": {
                "type": "string",
                "description": "A string specifying the format of the returned datetime. Uses Python's strftime format codes.",
                "default": "%Y-%m-%d %H:%M:%S"
            }
        },
        "required": []
    }
}
```